**Q: How does `/auto-mode-setup` in Claude Code work out my infrastructure? I assume it goes through my chat history.**

It never reads your messages. `/auto-mode-setup` drafts the `autoMode.environment` entries that tell Claude Code's auto mode classifier what you trust, and its scan always reads three groups of sources:

* The project's `CLAUDE.md`, `README.md`, config files, and git remotes
* Your `autoMode` and `permissions.allow` settings
* The hosts, buckets, and command names from the commands Claude ran in your recent sessions in this project

The third group is the part that draws on past sessions, and it comes from the commands Claude ran. Two further sources, one drawn from your shell history and one from the repositories under your home directory, are optional scans that Claude Code offers before it scans anything.